Write tools in Claude's Microsoft 365 connector are the tools that change things in Microsoft 365 rather than only reading or searching it. For work or school accounts, the connector exposes them when an organization enables write tools. They cover sending and organizing email, managing drafts and calendar events, updating mailbox settings, creating and updating files in OneDrive and SharePoint, and sending Teams messages. In Teams the reach stops at messaging: Claude can't change Teams settings, memberships, or permissions.